**Q: In my experience, an IAM grant and a key policy grant are interchangeable. Is that true for the KMS key I'm connecting to Claude?**

Not for Claude's customer-managed encryption keys (CMEK). Anthropic's role needs access in the AWS KMS key policy itself, and access granted through IAM instead of the key policy makes verification fail. Put the access in the key policy.

While you edit the policy, check its workspace coverage too. A `compartment_uuid` condition must list the compartment ID of each workspace the key is attached to, and a workspace missing from that condition is another cause of failed verification. This command prints the policy:

```bash
aws kms get-key-policy \
  --region <REGION> \
  --key-id <KEY_ARN> \
  --policy-name default
```